**Q: I run a small Etsy shop and I'm hopeless at answering reviews. Is there anything in the Claude marketplace for that?**

Yes. Review Replies for Etsy is a plugin in the Claude marketplace, listed at claude.com/marketplace/plugins/review-replies-for-etsy, and its purpose is to help Etsy sellers write replies to reviews in their own voice. Its listing describes four things that Claude does with it. Claude reads the seller's recent reviews and drafts a polite answer for each one. It also helps with bad reviews, and it shows what buyers praise or complain about most. The plugin therefore covers both the writing of individual replies and a wider view of what a shop's reviews say.